**`asyncio.gather` in Programmatic Tool Calling code**

`asyncio.gather` lets the Python code that Claude writes for Programmatic Tool Calling (PTC) on the Claude API run several tool calls in parallel. PTC means that tools are called from code in the code execution environment. In the Claude Cookbook example published November 24, 2025, `claude-sonnet-4-6` built a list of calls inside `async def main()` and awaited them together:

```python
import asyncio

async def main():
    exceeded_ids = ['ENG001', 'ENG003', 'ENG007']
    budget_tasks = [
        get_custom_budget({'user_id': emp_id})
        for emp_id in exceeded_ids
    ]
    budget_results = await asyncio.gather(*budget_tasks)
```